BigQuery Data Analytics is a plugin listed in the Claude plugin marketplace, at claude.com/marketplace/plugins/bigquery-data-analytics. Its maker is Google LLC. The listing describes the plugin's job in one line: "Connect, query, and generate data insights for BigQuery datasets and data." That description names three activities, all aimed at data held in BigQuery: establishing a connection to it, running queries against it, and producing insights from it.